Mei wants her father, who is far more comfortable in his native language than in English, to be able to chat aloud with Claude. She assumes that means a paid subscription or a particular device.

It requires neither. Voice mode, the feature in which a person speaks to Claude and hears spoken replies, supports many languages besides English on every plan: Free, Pro, Max, Team and Enterprise. That support extends across Claude Mobile on iOS and Android, Claude Desktop and the web. Languages other than English are in beta, as is voice mode itself. To see whether her father's language is offered and select it, Mei opens Settings > General and looks under Voice > Language. He then taps the sound wave symbol and starts talking.